**Tool use with streaming in the Claude API**

Tool use and streaming can be combined in the Claude API. Tool use means Claude calls a tool that the application defined, generating JSON arguments for it. Streaming means the response arrives as a series of events instead of one finished message. With both enabled, the application gets real-time updates while Claude is generating the tool arguments, and the user experience becomes more responsive. By default the API buffers and validates those argument chunks, so the updates come in groups, one top-level key-value pair at a time.